`stream.Next()` drives the live tail of a Claude Managed Agents session after a reconnect in the Go SDK. Here `stream` comes from `client.Beta.Sessions.Events.StreamEvents`, and `seenEventIDs` holds the IDs from the listed history. Each `stream.Current()` with a known `event.ID` is skipped. A new ID is recorded, the event is dispatched with `event.AsAny().(type)`, and `stream.Err()` is checked after the loop.

```go
tail:
for stream.Next() {
    event := stream.Current()
    if _, seen := seenEventIDs[event.ID]; seen {
        continue
    }
    seenEventIDs[event.ID] = struct{}{}
    switch event := event.AsAny().(type) {
    case anthropic.BetaManagedAgentsAgentMessageEvent:
        for _, block := range event.Content {
            fmt.Print(block.Text)
        }
    case anthropic.BetaManagedAgentsSessionStatusIdleEvent:
        if event.StopReason.Type != "requires_action" {
            break tail
        }
    }
}
if err := stream.Err(); err != nil {
    panic(err)
}
```